**Q: In the Compliance API's effective settings rows, `value` is sometimes a boolean, sometimes an array, sometimes an object. How do I know what to expect before I deserialize it?**

Read the row's `type` first. Every row in the effective organization settings response has `name`, `type`, and `value`, and `type` determines the shape of `value`. The five possible types are `boolean`, `integer`, `string_list`, `provisioning_mode`, and `data_retention`. These rows show three of them:

```json
[
  {"name": "content_redaction_enabled", "type": "boolean", "value": true},
  {"name": "ip_allowlist_ip_ranges", "type": "string_list",
   "value": ["10.0.0.0/8", "203.0.113.0/24"]},
  {"name": "data_retention_periods", "type": "data_retention",
   "value": {"chat": {"type": "fixed", "timescale": "day", "duration": 90}}}
]
```

Branch on `type` in your deserializer. The API reference for Get effective organization settings has every setting name and the `value` schema for each type.